**Two similar plugin directory messages in Claude Code**

Claude Code has two messages about a missing plugin directory, and they concern different things, so read the exact wording before choosing a fix. A hook that fails to run because the session's copy of the plugin's directory is gone from disk reports `Plugin directory does not exist: <path>`. A problem with an entry in a marketplace, the catalog that plugins are installed from, is worded `Plugin directory not found at path: <path>`.